February 16, 2027, at 10 AM Pacific Time (18:00 UTC) is a deadline for every organization that uses Auto mode in Claude Desktop on 3P with Amazon Bedrock. Until then, an action that the model provider doesn't review still gets reviewed by the software that runs Claude Desktop's sessions, which is Claude Code. What ends at that moment is Claude Code's built-in safety check.